The default retry policy of the Anthropic C# SDK resends certain failed Claude API requests up to two times, which makes three attempts when the original call is counted. It applies to these error types:

| Error type | Retried by default |
| --- | --- |
| Connection errors and timeouts | Yes |
| 408 Request Timeout | Yes |
| 409 Conflict | Yes |
| 429 Too Many Requests | Yes |
| 5xx server errors | Yes |

No configuration is needed to turn the policy on: a client created with `AnthropicClient client = new();` already uses it.